`usage`, returned with a Claude API response, holds five token counts that bill at separate rates. They are uncached input, 5-minute cache writes at 1.25x the input price, 1-hour cache writes at 2x the input price, cache reads at a price that differs by model, and output. A task's cost is the total of these priced counts over all of its requests. The Usage and Cost Analytics API reports the aggregate.